Locking the phone or leaving the Claude app while Claude is translating a face-to-face conversation brings that conversation to an end. The same result comes from tapping the close button, which is the control provided for finishing. These three ways of ending a session apply to live translation, a beta feature that Pro, Max, and Ultra subscribers use in Claude for Android or in Claude for iOS on iPhone only.